**For a live supervisor view of Zoom Phone activity, my understanding is that the Zoom plugin points you to webhooks. Correct?**

Correct. In the partner-built Zoom plugin for Claude, part of Anthropic's knowledge-work-plugins repository, the Zoom Phone skill lists a real-time supervisor dashboard among its high-level scenarios. The inputs it names are `phone.*` webhooks and call events. From those, the dashboard tracks four things: active calls, misses, rejects and queue pressure. It is the fifth of the eight Zoom Phone scenarios in the skill's scenarios file.